Did any research preview feature on Claude Platform pick up `claude-fable-5-2` when the model came out? One did. The release notes for November 9, 2026, which announced the launch of Claude Fable 5.2, also reported that a research preview feature had begun to support it, and that feature was Dreams.